Desert Rose is one of the themes in the theme-factory skill, which lives in Anthropic's GitHub repository anthropics/skills. A skill is a folder of instructions, scripts and resources that Claude loads dynamically for specialized tasks. The theme is defined in the file `skills/theme-factory/themes/desert-rose.md`, which describes it as "A soft and sophisticated theme with dusty, muted tones perfect for elegant presentations."